**Q: An old entry on our base branch is broken and keeps blocking unrelated PRs. I heard `scope-errors-to-changed` helps with per-entry problems but not whole-marketplace ones. True?**

True. When `scope-errors-to-changed` is `true` in the `validate-plugins` action from anthropics/claude-plugins-community, a per-entry invariant violation (I3–I6 or I8–I11) on an entry the pull request did not change is downgraded from ERROR to WARNING. A preexisting base-branch defect then cannot block an unrelated PR. The input defaults to `false`.

The README states that the whole-marketplace invariants, which carry no entry name, always error: I1 (sort order), I2 (duplicate names) and I7 (no direct edit of the assembled `marketplace.json`). The downgrade is also defeated by `fail-on-warnings`, which treats warnings as failures.